**`for attempt in range(5)`: the write loop after a refresh**

`for attempt in range(5)` retries nothing but `save_tokens()`, your secret-store write, in Anthropic's Python refresh sample for Linked billing (Claude Platform OAuth, beta). The loop backs off exponentially and runs with the connection's lock still held. After five failures, the raised `RefreshOnHoldError` has the unsaved tokens in `new_tokens`, which is None for any other cause. Store them, and don't refresh again.

```python
for attempt in range(5):
    try:
        save_tokens(connection_id, tokens)
        return tokens.access_token, tokens.expires_at
    except OSError:
        if attempt < 4:
            time.sleep(2**attempt)
```